# Troubleshooting: the AI-built interface works but feels flat

**Symptom.** The app that AI built runs correctly, yet it is unsatisfying to use. Claude Academy's "AI Fluency for Builders" course calls this "technically correct but experientially flat". Its Clinic Wait Time Project, Part 3 exercise has learners look for it after a rebuild with AI, note where AI nailed it, run a quick accessibility audit and document what AI missed.

**Possible cause 1: the request was a wish.** An instruction such as "make it look good" is not a spec and produces nothing useful. Describe the experience you want as precisely as you would describe a function.

**Possible cause 2: the feedback was written for a colleague.** A good critique and a description AI can act on are different artifacts, and a builder has to translate one into the other.

**Fix.** Two criteria from the lesson "Discernment for user experience" help locate the problem. Clarity & Mental Model asks whether the intended user, a clinic admin in this exercise, would recognize the language and patterns. Feedback & Error Handling asks whether the interface acknowledges actions and explains what to do when something goes wrong. These illustrative translations use them:

| Critique for a colleague | Description for AI |
|---|---|
| "The wording sounds like an engineer wrote it." | "Rename the heading 'Queue objects' to 'Patients waiting'." |
| "I can't tell whether it saved." | "After a save, show the message 'Wait time updated'." |
| "The error is a dead end." | "If loading fails, say so and tell the user to try again." |